**Q: What happens when a HIPAA-enabled organization sends the beta header for Claude's thinking titles? I assumed it would be silently ignored.**

It isn't ignored. The request returns a 400 error. The header is `thinking-display-titles-2026-12-01`, and it belongs to thinking titles, a way to show a short status line while Claude reasons before its answer.

The error comes from eligibility. Thinking titles aren't HIPAA eligible, so a Messages API request from a HIPAA-enabled organization that carries the header is rejected. The fix is to remove the header. Thinking as a whole doesn't need to go, because thinking on `/v1/messages` is HIPAA eligible and only the titles fall outside that eligibility.